Suppose a tool runner built with the `anthropic` Python SDK should have compaction triggered on the server at 80,000 input tokens. That figure is allowed, since the Claude API accepts trigger values from 50,000 upward. The `client.beta.messages.tool_runner()` call needs two arguments: `betas`, naming the beta `compact-2026-01-12`, and `context_management`, holding an edit of type `compact_20260112`.

```python
runner = client.beta.messages.tool_runner(
    ...,
    betas=["compact-2026-01-12"],
    context_management={
        "edits": [
            {"type": "compact_20260112", "trigger": {"type": "input_tokens", "value": 80_000}}
        ]
    },
)
```